In the back room of a print shop, a desktop computer drafts job quotes with Claude. The owner's developer has been given a service account key file and is scanning the list of `ANTHROPIC_GOOGLE_CLOUD_` settings for the one that takes its path.

That list covers the project, workspace ID, location, and base URL. It has no entry for the credential, because the SDK client for Claude Models on Google Cloud (Anthropic managed) defines no credential environment variable of its own. The client relies on Google's Application Default Credentials (ADC), and ADC's variable is the one to set:

```bash
export GOOGLE_APPLICATION_CREDENTIALS=/home/shop/quote-writer-key.json
gcloud auth application-default print-access-token
```

The second line checks that ADC is working. ADC is last in the client's credential order, so the key file applies only when the code passes neither a token provider nor a Google credentials object.